**Q: I keep getting two different explanations of how Claude Code qualifies for ZDR. One mentions API keys, the other mentions Enterprise. Is one of them out of date?**

Both are current. Claude Code is eligible for zero data retention (ZDR) through two separate offerings, and the way you access it determines which one applies:

- **Pay-as-you-go API keys from a Commercial organization:** coverage comes from that organization's Legacy ZDR arrangement for the Claude API, if it has one.
- **Claude Enterprise:** coverage comes from ZDR for Claude Code on Claude Enterprise, once Anthropic has enabled it for the organization.

ZDR is turned on per organization. If metrics logging is enabled in Claude Code, productivity data such as usage statistics is exempt and may be retained.